**The `diff` mod in background sessions**

Claude Code's `diff` mod, which shows uncommitted changes in a pane, treats background sessions somewhat differently. A background session is fullscreen even where the `tui` setting is `default`. In such a session the pane opens by itself only if the person kept it open before. The `/diff` command is unaffected and opens the pane there as it does anywhere else.